**Does Sett already run a fully autonomous user acquisition agent?**

Not at the time of Anthropic's case study. Sett, which makes playable ads (interactive mini-game advertisements) with Claude, was building toward one. Its architecture already orchestrated creative generation and production, and the next step was to connect that to performance data and contextual signals about how players engage with the ads. Early versions were in development, with some components in production. The system could already identify parts of an ad that weren't working, such as a puzzle too difficult for players to complete, and automatically ideate simplifications for the next iteration.